Port 9464 is the metrics port of self-hosted Claude Managed Agents server pods on Kubernetes. The server chart upgrade that enables the egress gateway (the `cma-egress` proxy for sandbox traffic) adds a network policy that closes it. If Prometheus scrapes the port, put the namespace that Prometheus runs in into `server.telemetry.prometheus.scraper.namespace` in `cma-server-values.yaml`. There is one exception: with `egressGateway.ownAPIPortPolicy: true`, the setting that keeps your own limit on API port 8400, you allow the scraper on port 9464 in your own policies instead.